Widget data in a Claude-made iOS Home Screen widget means the counts, streaks, lists, and other things a person enters. It is saved on the device where it was entered. It doesn't sync to another device, and it isn't included in the device's backups. It can still leave the device, because a widget can send it to a site the person allowed, a connected app, or Claude. These widgets are in beta on the Pro, Max, and Ultra plans.